**Everything reserved for Admin in the Claude Console on Claude Platform on AWS**

The Admin role, one of two Claude Console roles on Claude Platform on AWS (the other is Developer), is required for these areas:

- The **Logs** page.
- The **Compliance** page, where the Compliance API is turned on.
- The **HIPAA compliance** card, shown for organizations with an active private offer.

It is also required for these actions in the Console:

- Registering AWS KMS keys.
- Requesting higher rate limits.
- Setting monthly spend limits.
- Creating, renaming, or archiving workspaces.